**Where a `vlt_` ID comes from in Claude Managed Agents (Ruby)**

An identifier that starts with `vlt_`, such as `"vlt_01ABC..."`, names a vault: a container for MCP server credentials in Claude Managed Agents. A Ruby application that wants such a container, labeled with a readable name and tagged with its own user identifier, passes the label as `display_name` and the tag inside `metadata`. The beta-namespace call that takes both and returns the vault is `client.beta.vaults.create`.

```ruby
require "anthropic"

client = Anthropic::Client.new
vault = client.beta.vaults.create(display_name: "Alice", metadata: {external_user_id: "usr_abc123"})
vault.id
```